**`EnvironmentID`, `environmentId` and `environmentID`**

These three spellings all name the `environment_id` setting of the Claude Tag API (beta, Claude Enterprise only). The C# and Go SDKs use `EnvironmentID`, Java uses `environmentId`, and PHP uses `environmentID`. Two other settings vary as well: `guest_policy` and `reply_mode` are `GuestPolicy` and `ReplyMode` in C# and Go, and `guestPolicy` and `replyMode` in both Java and PHP. C# and Go also capitalize `Enabled`, `Instructions`, `Model` and the `Settings` object.